One of your client-side tools returns a download link with an API key inside it, and Claude Platform's web fetch tool won't follow it. Tool results don't establish that you provided a credential. Only the system prompt or a user message's text does that. The same holds for a password embedded in a URL. To get the link fetched, include it in a user message. Otherwise the result is the `url_not_allowed` error.